A theme park operator's developer loads Claude Enterprise spending into a spreadsheet and formats the cost cells as dollars. The ride-maintenance project suddenly appears to cost 86,400 after discounts and 96,000 at list prices.

The figures came from the Usage and Cost Analytics API's beta report by claude.ai project, and the unit was misread. Both cost fields in a row are decimal strings in cents:

| Field | Value returned | In USD |
| --- | --- | --- |
| `amount` | `"86400.000000"` | $864.00 |
| `list_amount` | `"96000.000000"` | $960.00 |

The fix is to parse each string as a decimal number and divide by 100 before applying a currency format.

A low figure has a different possible cause. If the operator is on a seat-based Enterprise plan, usage that seats cover is missing from `amount` and from `list_amount` alike.